A release engineer runs Claude Code every night from a script that drafts changelog text. The office connection drops now and then, so she wrote a wrapper that restarts the whole job at any sign of a cut-off answer.

Claude Code already handles part of this in non-interactive sessions, which include `-p` runs, Agent SDK runs and cloud sessions. When a response in the main conversation is cut off and contains text but no tool calls, the turn continues from the partial output. The notice ending in `The response above may be incomplete.` appears for such a response only once Claude Code has used up those continuations.

Her wrapper dates from an older release. Before v2.1.246, Claude Code ended a non-interactive turn with the notice on the first cut-off. On v2.1.246 or later, seeing the notice after a text-only response means the continuations have run out.